A user working with QuickDesign through Claude might ask for captions burned into a TikTok, Reels or UGC (user-generated-content style) clip, or for words that light up one at a time as in karaoke. They might want a transcription in another language with their own font and colors, or on-screen text that lines up with what is said. Each of these is handled after generation, in post-production, by the `quickdesign video subtitle` command, as the auto-subtitle reference of the quickdesign skill in anthropics/claude-plugins-community directs.